Joining Compliance API Activity Feed events to a plugin inventory needs no ID translation in Claude Enterprise, because the plugin, version and marketplace IDs in those events match what the Plugins API returns. The join should allow for marketplaces with no match. A marketplace of plugins published by Anthropic is one example that an event may name although the Plugins API does not list it.